**Switching conversations mid-run carries your current permission mode**

When you move between saved conversations without leaving Claude Code, the permission mode you're in normally comes along. The command for this is `/resume`, and giving it an argument makes no difference to the rule.

One case replaces your mode: the target conversation ended in plan mode and hasn't been open yet during this run. It then opens in plan mode, and launch flags `--permission-mode` and `--dangerously-skip-permissions` don't stop that. A deny rule on `ExitPlanMode` or `permissions.denyInsteadOfPrompting` can. Returning to your starting conversation, or to one left through `/clear` or `/resume`, keeps your present mode.